An organization that drops a person from its Claude Team plan may get something back for the current billing cycle. If the removed member was sitting in an additional seat, meaning one beyond the five members included by default, the organization receives a prorated credit. The credit is tied to those extra seats past the default five.